**Is there a "force" option for overwriting an agent's configuration in Claude Managed Agents? One pipeline owns this agent and should always win.**

Leave `version` out of the UpdateAgent request. On `POST /v1/agents/{agent_id}` that optional field selects the behavior:

- Without `version`, the update is unconditional and the last write wins.
- With `version` (>= 1), the update uses optimistic concurrency, meaning a mismatch returns 409.

A single pipeline that owns the agent can omit it. If a second writer ever appears, include `version` so that a conflicting edit is reported as a 409 and not simply overwritten. In Python and TypeScript the method is `client.beta.agents.update`, and the SDK adds the beta header `anthropic-beta: managed-agents-2026-04-01` for you.